An editor let Claude rework a shared newsletter draft in Google Docs, and she now prefers the earlier structure. She looks through the file's history for an entry labeled Claude and finds only her own name.

That is how Claude for Google Workspace behaves. The sidebar extension, in beta for Pro, Max, Ultra, Team, and Enterprise plans, makes changes in place in the document, spreadsheet, or deck. Google records them under the user's name, so they appear in File, Version history like any edit she makes herself.

She has two ways back. Undo reverses the last change. For a larger rollback, she opens File, Version history and restores an earlier version from before Claude's edits. The same methods apply in Google Sheets and Google Slides.